City council agendas are usually a page or two, and a neighborhood newsletter tool has Claude read them from links. Occasionally a link leads to an enormous budget packet. The developer's fix is a hand-kept list of banned addresses, which is always one surprise behind.

The web fetch tool suits the reading job and is available on the Claude API at no additional cost. The developer pays only standard token costs for fetched content that becomes part of the conversation context. That makes size the real risk, since an inadvertently fetched large document can consume excessive tokens.

The `max_content_tokens` parameter guards against this by limiting the fetched content. Set it to fit the use case and the budget. As a reference point, an average 10 kB webpage takes about 2,500 tokens, while a 500 kB research paper PDF takes about 125,000.